The `data` array in the default response of the Claude Rate Limits API workspace endpoint, `/v1/organizations/workspaces/{workspace_id}/rate_limits`, lists only rate limit groups that have an override on that workspace. A group missing from `data` has no workspace override at all. Its absence doesn't make the workspace unlimited: the organization-level limits for that group are inherited and apply. This reading holds for the default mode, without `include_inherited=true`.